Scheduled routines in Claude Tag changed how they could post to Slack channels with the Claude Code 2.1.269 release on September 11, 2026. Previously, every routine run posted a new top-level message in the channel. After the improvement, a run was also able to reply inside a thread that already existed.